With `workspace:manage_tunnels` as its scope, a Workload Identity Federation access token can call the MCP tunnels API on Claude Platform. The permitted operations are:

- create, list, get, and archive tunnels
- register and archive CA certificates
- reveal and rotate the tunnel token

When a federation rule is created from the create-tunnel modal window in the Claude Console, this scope is locked.